**The `folder` and `file` parameters of `claude://cowork/new`**

`folder` and `file` are optional parameters of `claude://cowork/new`, the deep link that starts a Claude Cowork session in Claude Desktop on macOS, Windows, and Linux. Each takes a URL-encoded absolute path: `folder` names a folder to attach and `file` names a file to attach. Repeating either parameter attaches more than one item.

```
claude://cowork/new?folder=%2FUsers%2Fme%2Fdocs&folder=%2FUsers%2Fme%2Frepo&file=%2FUsers%2Fme%2Fdocs%2Fnotes.md
```

This link supplies two folders and one file. Claude Desktop asks the user to confirm each folder before it's used.